Enforcing formatting in generated Word tear sheets is handled through code rather than prose in S&P Global's partner-built plugin for financial research. Prose rules about colors and spacing still exist under the heading Style Configuration, but they count only as documentation. What actually enforces the style is a set of five exact docx-js component functions that Claude is told to paste into each generated Node script, with custom docx-js styling code forbidden. This arrangement belongs to the `tear-sheet` skill, found at plugins/partner-built/spglobal/skills/tear-sheet/SKILL.md in anthropics/financial-services.